A developer at a language-tutoring startup already has working code that lists people and sends invitations in the company's Claude Console (Claude Platform) organization. The startup has now added Claude Enterprise (claude.ai) for its curriculum staff, and she wonders how much to rewrite and whether team groupings could be mirrored in both places.

The Admin API's member endpoints (`/v1/organizations/users`) and invite endpoints (`/v1/organizations/invites`) are the same endpoints for both organization types. Her request paths carry over, although the Enterprise side needs its own Enterprise Admin API key and has its own Claude Enterprise organization roles. Team groupings cannot be mirrored: the group endpoints (`/v1/organizations/rbac_groups`) and custom-role endpoints (`/v1/organizations/rbac_roles`) exist only for Claude Enterprise. Custom roles are read-only even there, so her code can display them but not edit them.